A contractor named Tomasz has been asked to add live support to a furniture retailer's Android app. The app already starts up correctly, but he doesn't know what has to happen before a customer can open a support conversation.

The Zoom plugin's Contact Center Android SDK lifecycle guide, found in Anthropic's knowledge-work-plugins repository, calls this stage channel initialization and gives four ordered steps:

1. Get the service from `ZoomCCInterface`.
2. Build a `ZoomCCItem`, the object that carries settings such as `sdkType` and `serverType`.
3. Call `service.init(item)`, passing the item just built.
4. Add one or more listeners.

The item must exist before `service.init(item)` runs, because that call takes it as its argument. In the guide's order, all four steps come after the one-time setup in `Application.onCreate` and before the launch stage, where `fetchUI()` is called.